An IT lead at a university department is checking whether the software her staff already use matches what the Operations plugin from anthropics/knowledge-work-plugins can connect to. The plugin's README lists six MCP integration categories with example tools.

ITSM (ServiceNow, Zendesk) enables ticket management, change requests and incident tracking. A project tracker (Asana, Jira, monday.com) brings project status, resource allocation and task tracking. A knowledge base (Notion, Confluence) supplies process docs, runbooks and policies. Chat (Slack, Teams) supports team coordination, approvals and status updates. Calendar (Google Calendar, Microsoft 365) enables meeting scheduling and deadline tracking, and email (Gmail, Microsoft 365) covers vendor communications and approvals.

Those names are examples. For a tool that does not appear among them, she can check the plugin's CONNECTORS.md file, which holds the full list of supported integrations.